A site reliability manager suspects that responders read Claude's first-pass diagnosis in the incident channel and act on it straight away. He wants a number to confirm or dismiss the suspicion.

Anthropic's On-Call Kit defines one in `eval/replay.md`: the rubber-stamp fraction. It is the share of the week's diagnoses that a human acted on with no recorded verification step. Having no recorded verification means that no evidence link was clicked, there was no pushback, and no independent check was noted in-thread.

To work it out, the manager takes the week's diagnoses and counts those that were acted on with none of those signs recorded. The figure is trended in the weekly handoff next to false pages, so both appear in the same place. It is one of three standing operational metrics that the kit tracks weekly.